# Where a keyword sits: reading `input_schema` restrictions

When a self-hosted sandbox worker wraps an MCP server for Claude Managed Agents (beta, header `managed-agents-2026-04-01`), each MCP tool's `inputSchema` becomes the `input_schema` of a custom tool declared on the agent. Usually nothing has to change. Familiar keywords such as `title` and `additionalProperties` are accepted, and the SDK's MCP helpers preserve the server's tool names and descriptions.

The API refuses two groups of keywords, and their reach differs. Reference keywords such as `$ref` are rejected wherever they occur. The combinators `oneOf`, `anyOf`, and `allOf` are rejected at the schema's top level. A check therefore needs a full walk for references and a look at the root for combinators.

This schema fails even though its reference is nested inside a property:

```json
{
  "type": "object",
  "properties": { "window": { "$ref": "#/$defs/Window" } },
  "$defs": {
    "Window": { "type": "object", "properties": { "start": { "type": "string" } } }
  }
}
```

Generators such as Pydantic produce this shape when they factor schemas into `$defs`. Inline the definition before declaring:

```json
{
  "type": "object",
  "properties": {
    "window": { "type": "object", "properties": { "start": { "type": "string" } } }
  }
}
```

Inlining is one of two cases that need extra work. The other arises when two servers expose a tool of the same name. There you write the wrapper yourself, give it a prefixed name, and have it call the server's original tool.

A clean schema is only part of acceptance. The declaration's `name` must be unique within the agent, its `description` must be present and non-empty, and the agent's `tools` array may hold no more than 256 entries.